**The system init message and MCP server status**

The system init message in the Claude Agent SDK includes an `mcp_servers` array that shows the connection status of Model Context Protocol (MCP) servers, the servers that provide external tools. TypeScript exposes the array as `message.mcp_servers`, and Python exposes it through `message.data.get("mcp_servers")`. A server that needs authorization may still appear as `pending` when this message is emitted.

```typescript
if (message.type === "system" && message.subtype === "init") {
  console.log("MCP servers:", message.mcp_servers);
}
```

```python
if isinstance(message, SystemMessage) and message.subtype == "init":
    print("MCP servers:", message.data.get("mcp_servers"))
```